You don't need to unlink anything when an AWS account, Google Cloud project or Azure subscription fails its refresh in the Verification Portal for Claude Platform, because the link stays in place. What's needed is a fresh grant of access. Go to **Linked accounts**, choose **Link account**, and supply the same account as before (the project ID, if it's a Google Cloud project). Carry out the setup shown on screen, confirm with **I’ve granted access**, and finish with **Verify**. These steps answer the refresh message “Couldn’t verify access”.